A pharmacometrician's forecasting session ended partway through the modeling phase, and she suspects that something is still computing on her workstation.

That can happen with the clinical-trial-forecast skill from Anthropic's anthropics/life-sciences repository. The workflow stops its background simulation jobs when it finishes, but a job can keep running if a session ends early. The skill's README gives a two-step cleanup. She first finds the job:

```
ps axww | grep "bg.py _run"
```

Then she stops it, replacing `PID` with the job's process ID:

```
kill -- -PID
```

The minus sign in front of `PID` is part of the command. Written this way, the command also stops the simulation that the job started, so one step ends both. A run that completes normally needs no such cleanup.